Getting from a web or mobile host app to a bot conversation in Zoom Virtual Agent takes a chain of layers. The host app leads to an SDK, the SDK leads to campaign or entry routing, and the routing leads to bot conversation state. The SDK in that chain is the Zoom Campaign SDK, whose file is `zcc-sdk.js`. This ordering is the one given by the virtual-agent skill in the Zoom plugin, a partner-built Claude plugin.